A team lead choosing which model runs a batch of olympiad problems wants to know how the workflow changes with that choice.

The math-olympiad skill (anthropics/claude-plugins-official, version 0.1.0) sets defaults per model tier, with full details in `references/model_tier_defaults.md`:

| Model | Solvers | Verify passes | Abstain after | Presentation |
| --- | --- | --- | --- | --- |
| Haiku | 8 | 3 | 2 revise fails | skip |
| Sonnet | 4 | 5 | 3 revise fails | yes |
| Opus | 3 | 5 + full pattern sweep | 4 revise fails | 2 drafts, pick cleaner |

Solvers are parallel attempts, verify passes are adversarial checks of a proof, a revise fail is an unsuccessful repair of a hole, and presentation is the final polishing step. The skill's principle is that weaker models get more parallel attempts and faster abstention, while stronger models get deeper verification and more presentation effort.